`path.basename()` in TypeScript and its Python counterpart `os.path.basename()` belong in any code that saves files downloaded from the Claude API's code execution tool, the sandbox in which Claude runs code and creates files. Applying the function to a filename before writing guards against path traversal attacks, in which a name points outside the intended folder. Always sanitize first, and write into a dedicated output directory. In this TypeScript example, `filename` is the name of a downloaded file:

```typescript
import path from "path";

const safeName = path.basename(filename);
const target = path.join("outputs", safeName);
```